A tech lead reviewing an agent's run counts five calls spent on getting one stock alert out and asks how many it ought to take. The notify-templates skill from StockPilot, the inventory-agent workshop in anthropics/cwc-workshops, gives a ceiling of two.

It describes the whole job as one read for the needed data, and only if that data is not already at hand, followed by one append to the outbox file, `/mnt/user/sinks/outbox.jsonl`. With the figures already available, the append is the only call. The skill puts the test plainly: "If you're making more than two calls to send a notification, you've over-engineered it."

The low count follows from how the skill frames the task. Notifications are fixed templates with slots to fill, and it tells Claude not to spawn a subagent for them. By that measure, the five-call run was over-engineered.